**Q: I use chat with Claude daily, but I'm steering every turn, and nothing moves when I step away. Does the scientists' course go beyond that?**

Yes. AI Fluency for Scientists (beta), a Claude Academy course, describes the same limit: in a chat you direct every step, so the AI saves you time only while you are there. Its section "Learn to work agentically" addresses this by teaching you to hand over a whole workflow, and to work out whether you can trust the result. You finish that section with two things: a tested skill that does part of your work the way you would, and an agent that reports on your field every week.